**What limits Claude's reach on a Files.com site**

When Claude works with a Files.com site, its reach ends where the connected account's authorization ends: only files and folders that this account may use are open to it. The limit exists because the Files.com MCP connector, listed in the Claude marketplace, "uses your existing Files.com permissions and access controls", in the words of its listing.